**Questions about prices, quotes and evidence in the S&P Global earnings preview**

These answers describe the report template of the earnings-preview-beta skill, which S&P Global's plugin contributes to the anthropics/financial-services repository. The report's Appendix documents each claim in a column named Source & Derivation.

*How does the report show the stock's reaction to past earnings?*
A line chart of daily closing prices over 1 year has a vertical dashed line at every earnings date. Each label names the quarter and gives the 1-day move, found by comparing the earnings-date close with the following trading day's close. Green marks a positive reaction and red a negative one.

*What does the Appendix record for a raw value such as a price?*
It records the label "S&P Capital IQ" followed by the specific MCP function call and its parameters. The label must never stand alone. For a price the template shows:

```
get_prices_from_identifiers(identifier='[TICKER]', periodicity='day')
```

Financial line items use `get_financial_line_item_from_identifiers` with identifier, line_item, period_type and period.

*What about a return, margin, growth rate or P/E?*
Those are calculated values. The row spells out the whole formula, and each number in it is a clickable link to its own Appendix row.

*How is a statement from an earnings call documented?*
The row contains the excerpt word for word in italics, along with the transcript's name and its `key_dev_id`.

*What does a Kensho result require?*
It requires the key finding, the search query that produced it and a clickable URL to the original publication. No Kensho-sourced claim may go without that link.

*Where do management quotes belong?*
They are woven into the executive thesis narrative as `<blockquote>` elements and are never collected under a separate heading.